**I've got a project idea I really love. What would the Intuition Pumps skill in Anthropic's bio-research plugin tell me to do with it?**

It would tell you to be suspicious of it and to give it some rivals. Two of the skill's seven key principles apply here. The first, "Reversal of Polarity," says to treat research ideas with skepticism instead of reverence; in its words, "Look for flaws before falling in love." The second, "Comparison Shopping," says to develop multiple ideas in parallel. The skill's stated reason is that the act of comparison improves decision-making. In practice, you would search your favorite idea for weaknesses and work up other candidates to set beside it.